Uploads to the Claude Files API travel one way: a CSV or image that you sent in can be referenced in Messages requests, but requesting its content back fails with a 400 error. Outputs are different. A chart from the code execution tool or a file made by a skill can be retrieved. The file's metadata separates the two cases, because only retrievable files show this:

```json
"downloadable": true
```